`respond_by` is a field in a Safety Notice, a message that Anthropic sends in Enterprise Frontier Safeguards (beta) about your Safety Cases or your organization. It holds the time by which Anthropic asks for an answer, or `null`. The value doesn't extend the 7 calendar days that you have to respond to a Safety Case. How you answer depends on `kind.type`: for `response_requested`, write your response file, and for `question`, contact your Anthropic account team.